A code-review bot is moving to a new runtime setup for its Claude agents. Several long reviews are still running on the old one. The developer wants to freeze the old setup against changes without cutting those reviews short.

Archiving fits this case. In Claude Managed Agents, an environment is the configured setting that a session runs in, and an archived environment becomes read-only while its existing sessions continue. The Anthropic Go SDK call takes the environment ID and an empty params struct:

```go
_, err = client.Beta.Environments.Archive(ctx, environment.ID, anthropic.BetaEnvironmentArchiveParams{})
if err != nil {
    panic(err)
}
```

Deleting would not work at this point, because an environment can be deleted only when no sessions reference it. After the archive call, the reviews in progress carry on and the old environment is read-only.